**Estimating the bill for a mid-conversation handover**

A toxicology study companion keeps a long textbook chapter and the whole chat in the prompt cache. Now and then a model's safety classifiers refuse a turn, and the app retries it on a different Claude model. While building a cost spreadsheet, the developer adds a row for writing the entire conversation to the cache a second time.

Fallback credit on Claude Platform is the reason to reconsider that row. A prompt-cache write is the charge for storing a prompt prefix so that later requests can reuse it. With fallback credit, a retry of a refused request on another model is billed as if the conversation had been on that model from the start, so the prompt-cache write is not paid twice.

The credit concerns retries of refused requests on another model, which is exactly the study companion's case.